**Model-specific later date in the ZDR eligibility process**

A later date is a deadline that Anthropic can give a Claude Platform company for one specific model. It replaces the usual timing of the end-customer eligibility steps, which otherwise must be complete before you offer your customers zero data retention (ZDR) on the models the check covers. For the named model, complete the steps by the date Anthropic gave. Acceptance of the **Platform Zero Data Retention terms** may still be needed ahead of that date.